A call-center supervisor writing a one-page guide for her team asks the developer what happens on the representative's side, from connecting to a caller's screen to leaving it. The zoom-cobrowse-sdk skill in the partner-built Zoom plugin (anthropics/knowledge-work-plugins) describes the Zoom Cobrowse SDK agent flow. First the agent page fetches a JWT with role_type=2, the agent role, from the company's own server, and it loads an iframe pointing to the Zoom agent portal with that token. The representative types in the caller's 6-digit PIN, and on connection the `session_joined` event fires. The representative then sees the caller's browser and can use annotations, remote assist (scrolling the caller's page) and zoom. To finish, the representative clicks the "Leave Cobrowse" button.